# Token and Scope Errors in Zoom Integrations

Anthropic's knowledge-work-plugins GitHub repository contains a partner-built Claude plugin for planning, building and debugging Zoom integrations. Inside the Zoom plugin's general skill is a use-case guide titled "Token and Scope Troubleshooting", which describes token and scope errors as the most common failure mode across Zoom REST API integrations and SDK backends. A token is the credential an app presents to Zoom, and its scopes are the permissions granted with it.

The guide names four symptoms that point to this class of problem. Three are error messages: `Invalid access token`, `Access token is expired` and `does not contain scopes:[...]`. The fourth is a report from a developer that the integration "works for me but not for other users/accounts".

Diagnosis draws on three of the plugin's skills in a fixed order. The zoom-oauth skill comes first, so that the developer understands which grant type is in use and why. The zoom-rest-api skill follows and ties the failing endpoint to its required scopes and app type. The zoom-webhooks skill is third and optional, and it serves to verify that webhook requests are being validated correctly.

Triage opens with two identifying questions. One concerns the app type, which may be Server-to-Server OAuth (abbreviated S2S), General App (User OAuth), Chatbot, Meeting SDK or Video SDK. The other concerns the token actually being sent, which may be a user OAuth access token, an S2S OAuth access token, a bot token or an SDK JWT (JSON Web Token). The guide places both questions ahead of every later step, including capturing the endpoint and mapping it to scopes.